**Q: I'm an Owner on our Enterprise plan. I clicked the settings icon on a shared Claude Code cloud environment in the selector and everything is locked. Did I lose permissions?**

Your permissions are intact. In the environment selector, a shared environment's settings icon shows a summary of its configuration, and that summary is read-only for every member, Owners included.

To make changes, go to the **Cloud environments** page in admin settings at claude.ai/admin-settings. On Team and Enterprise plans, Owners create, edit and archive shared environments there. Each shared environment has a name, a network access level, environment variables in `.env` format (one `KEY=value` pair per line, such as `NODE_ENV=development`), and a setup script that runs before Claude starts working.